**Can Claude's security data sit in the same format as our other apps' data?**

*We monitor a huge pile of applications, and every one reports differently. I want Claude in a common view where I can spot drift. Who does that?*

Look at Obsidian Security. It extracts posture and activity data from the Claude Compliance API, which lets security platforms monitor Claude activity, and from 200+ other applications. Obsidian normalizes that data, and enterprise customers use it for continuous governance, drift detection, and identifying and investigating potential threats. The Compliance API itself is available to Claude Enterprise plans and Claude Platform customers. For Claude Enterprise, its activity feed covers user logins, admin actions, and configuration changes.